**I'm new to tool use with Claude. If I let it run shell commands, edit files and keep notes between sessions, do I lose zero data retention or HIPAA coverage?**

You keep both if you use the Claude API's client-side tools for those jobs. The bash tool (`bash`), the text editor tool (`text_editor`) and the memory tool (`memory`) are all used through `/v1/messages`, and each is eligible for HIPAA readiness and for zero data retention (ZDR), under Legacy ZDR as well as the beta Enterprise Frontier Safeguards (EFS ZDR) arrangement. Bash and the text editor run in your own environment. The memory tool relies on client-side storage, so you decide how long its data is kept.